`setSpokenLanguage()` is the method of `IZoomVideoSDKLiveTranscriptionHelper` that sets the spoken language for live transcription in the Zoom Video SDK for Linux. Calling it is optional. It takes a language ID, which comes from `getLTTLanguageID()` on an item of the list returned by `getAvailableSpokenLanguages()`. The Zoom plugin's video-sdk/linux skill confirms that the list is non-null and that `GetCount() > 0` before it picks the first item. Here `ltt` is the live transcription helper.

```cpp
IVideoSDKVector<ILiveTranscriptionLanguage*>* languages = ltt->getAvailableSpokenLanguages();
if (languages && languages->GetCount() > 0) {
    ltt->setSpokenLanguage(languages->GetItem(0)->getLTTLanguageID());
}
```